**Four inputs that cause an error in hybrid search**

Passing `k=0` to a search, supplying a negative `k_rrf`, sending query text that is not a string, or providing no indexes at all will each raise an error in one implementation of a hybrid retrieval-augmented generation (RAG) pipeline. The rules differ slightly for the two numbers: `k`, the count of top documents, is rejected when non-positive, while `k_rrf`, the rank fusion constant, is rejected when negative.

```python
def search(self, query_text, k=1, k_rrf=60):
```

These checks belong to the notebook version of the Python `Retriever` class in Claude Academy's course on Claude with Google Cloud's Vertex AI.